A developer writing and testing code on a personal machine needs a way to call the Claude API as themselves. For Claude Console accounts, the method to pick in that situation is signing in with the `ant` CLI, known as CLI sign-in. Requests made this way come from you, not from a service account, and they reach one workspace only.